Leila is a graduate student with several hundred markdown notes on medieval trade routes. The folder has grown messy, and she assumes that a coding tool is no use to someone with no code.

Claude Code works in any directory. Leila can start it inside her notes vault, just as a writer could inside a documentation folder or any other collection of markdown files:

```bash
cd /path/to/project
claude
```

She replaces the path with her notes folder, then asks Claude to search, edit and reorganize the content the same way a developer would with code.

She can keep editing notes in another application too. Claude reads files fresh on each tool call, so a change she makes elsewhere becomes visible to Claude the next time it reads that file.